Dana runs legal operations and has to decide which colleagues to invite to a rollout session for a new product-law tool. She assumes that only the lawyers need to come.

The Product Counsel Plugin in Anthropic's claude-for-legal repository is meant for four roles, so her list should be wider. Each role has its own primary workflows:

- **Product counsel** handle launch review, feature risk assessment and calibration maintenance, which means keeping the company's risk calibration table accurate.
- **Product managers** use the "is this a problem?" triage on a self-serve basis.
- **Marketing** runs claims review before copy ships.
- **The GC (general counsel) or legal leadership** uses feature risk assessments for escalated items.

Dana therefore invites a product manager and a marketer along with counsel and the GC. Whichever role asks, the output is a draft that a lawyer reviews, verifies and decides on.